**Designing a front end with Claude without making API calls**

A designer wants Claude to draft an interface and then rework it through several rounds, and has no plan to call the Claude API for the job. What suits this task is a workspace with a canvas and design tools, where Claude produces a design and the iteration happens interactively. Anthropic offers that workspace for frontend design outside the API under the name Claude Design.